Logs at a restaurant menu-writing service show an all-clear for the encryption key with no warning before it, and the handler throws an exception because it finds no open incident.

That sequence is possible with organization webhooks (beta, Claude API). Either encryption key event can be missed, so `external_key.recovered` may come alone, and `external_key.failed` may come twice in a row. A handler can avoid assuming an order by treating both alike, as in this Python fragment that runs after it returns `2xx`:

```python
if event["data"]["type"] in ("external_key.failed", "external_key.recovered"):
    key_id = event["data"]["id"]
    path = f"/v1/organizations/external_keys/{key_id}/validate"  # POST this
```

The events also shouldn't be the only signal that a customer-managed key has failed. The service alerts on `cmek_key_disabled`, `cmek_key_network_blocked` and `cmek_key_unreachable` from the Messages API, and catches up on missed events at a regular interval.